To register a KMS key from a terminal on Google Cloud (Anthropic managed), set `ANTHROPIC_GOOGLE_CLOUD_PROJECT` and let `gcloud` print the access token inside the curl command:

```bash
curl https://claude.googleapis.com/v1/projects/$ANTHROPIC_GOOGLE_CLOUD_PROJECT/locations/global/claudeOrganization/invoke/v1/organizations/external_keys \
    -H 'Content-Type: application/json' \
    -H 'anthropic-version: 2026-10-21' \
    -H "Authorization: Bearer $(gcloud auth application-default print-access-token)" \
    -d '{
          "provider_config": {
            "kms_arn": "arn:aws:kms:us-east-1:111122223333:key/abcd1234-5678-90ab-cdef-000011112222",
            "type": "aws"
          },
          "user_profile_id": "uprof_01SDCCSbTxrXDpWc1phhtcfK"
        }'
```

Three headers are sent, with no workspace header among them. The `user_profile_id` permanently ties the key to one customer. The Claude API operation behind this request is the beta Create External Key endpoint.